Writing SQL with several joins, subqueries and aggregations can cost a human a lot of time, and a large language model can generate such queries instead. Builders of applications and chatbots have a related need, which is a more intuitive way for their users to interact with a database. One technique covers both needs: Text to SQL, where natural language goes in and a SQL query comes out. A Claude Cookbook guide from September 23, 2024 demonstrates it with Claude, set to `claude-sonnet-5-5`.